**`tool_use` versus `server_tool_use` on the next turn**

`tool_use` (a client tool call) and `server_tool_use` (a server tool call) get separate treatment when they sit before the last `fallback` block, the marker of the final model handover in server-side fallback (Claude API, beta). When the assistant turn goes back:

- `tool_use`: omit it, and send no `tool_result` for it.
- `server_tool_use` that has a result: keep the call together with its result.
- `server_tool_use` with no result: omit it.

These rules matter only after a refusal partway through a stream.